**`mode="auto"` on the Python MCP SDK `Client`**

`mode="auto"` is the default mode of `Client`, the object through which a Python program talks to a Model Context Protocol (MCP) server. In this mode the client probes `server/discover` and falls back to the 2025-11-25 handshake. The "Build an MCP client" tutorial, written for SDK 2.4.0 or higher, passes the setting explicitly even though it is the default:

```python
Client(
    server_params,
    mode="auto",
    client_info=Implementation(name="mcp-client-python", version="1.0.0"),
)
```

Here `server_params` is a `StdioServerParameters` object describing the server command.